**Q: My system prompt is the same in every request. If I use automatic prompt caching on the Messages API, am I stuck with one cache marker, or can the system prompt get its own?**

You can combine the two. A `cache_control` marker shows where the text to cache ends, and the API caches from the start of the request up to it. A system prompt that never changes can be given a marker of its own.

Automatic caching then handles the conversation that follows. You enable it by passing `cache_control` at the top level of the request, next to `model` and `messages`, in every request. The API puts that marker at the end of each request, so it moves forward with the conversation while the system prompt's marker stays in place.